A travel-booking agent built on Claude Fable 5.1 checks flights, hotels and trains through tools. Its chat window shows nothing between steps, and the developer is about to add forceful instructions telling the model to speak up.

Before editing any prompt, he should check whether the updates exist but never reach his client. Claude Fable 5.1 writes short notes between tool calls about what it just found and what it is doing next. The Claude API returns these as progress-update `thinking` blocks. Under the default `thinking.display` value, `"omitted"`, those blocks are empty.

An app that never changed `display` may therefore look silent simply because it hasn't requested the notes. Setting `display: "updates"` (beta, header `thinking-display-updates-2026-08-18`) delivers them, and `display: "summarized"` delivers them with summarized reasoning. Once the notes arrive, he can judge whether the agent still needs prompting to say more.